**Q: I expected an "Open Claude Console" button for Claude Models on Google Cloud (Anthropic managed), but the Claude page shows "Finish Setup." Does that mean our organization never got created?**

It was created. The **Finish Setup** label tells you that your Anthropic organization exists but its setup is still incomplete.

What's outstanding is the organization details form, and an administrator has to finish it. During setup, the details collected are the organization's name, entity type, country and intended use.

When the organization becomes active, the button on the Claude page in the Google Cloud console reads **Open Claude Console**, and clicking it takes you to `platform.claude.com` after Google Cloud checks your IAM access.